Summarizing a conversation on the Claude API can happen as a background request, according to Anthropic's announcement of September 14, 2026. The application picks the moment for the summary, without waiting for the conversation to hit a limit, and the request that produces it can run in the background. This option is part of on-demand compaction, in beta on select models with the `compact-2026-09-04` header.